Lucia remembered that a colleague had gotten a useful explanation of seat tiers from the assistant in their Claude for Government admin portal last month. She hoped the service had stored the exchange somewhere so she could reread it.

It hasn't. For Ask Claude, the panel where administrators question Claude, the Claude for Government service doesn't log or keep the questions, the answers, or the data that Claude read. What it does record is:

- who asked
- when they asked
- which kinds of data Claude read
- counts, such as tokens used

That record covers that her colleague asked something and when, but not the wording on either side. Lucia's practical option is to ask the question again. What Anthropic keeps from model requests is a separate matter, covered under data storage and retention for Claude for Government.